`pdf_data` is an ordinary Python string holding a PDF in base64 form, and one copy of it can serve several entries in a call to Claude's Message Batches API. It is produced by downloading the bytes at `pdf_url` with `httpx2`, encoding them, and decoding the result as UTF-8:

```python
import base64
import httpx2

pdf_data = base64.standard_b64encode(
    httpx2.get(pdf_url, follow_redirects=True).content
).decode("utf-8")
```

Each batch entry then sets the `data` field of its `document` source to this same variable while supplying its own prompt in the `text` block.